Starting a session in Manual mode is different from losing auto mode, the Claude Code mode where a classifier rather than a person reviews each action. When an organization has the HIPAA configuration applied, Claude Code opens sessions in Manual mode, yet developers can still use auto mode. This behavior is stated in the HIPAA settings example README that Anthropic keeps in the anthropics/claude-code repository on GitHub.